An engineer on a furniture retailer's shopping assistant is writing an internal wiki note about a Claude feature that condenses long chats. Having seen that it qualifies for zero data retention, he drafts a line saying it is HIPAA eligible as well, assuming the two go together.

The draft is wrong. Threshold compaction, the beta Messages API feature that automatically summarizes older context when input tokens reach a trigger, has two separate data handling statuses:

| Item | Status |
| --- | --- |
| Zero data retention (ZDR) | Eligible, with restrictions for Covered Models |
| HIPAA | Not eligible |

ZDR eligibility does not carry HIPAA eligibility with it for this feature. His corrected note should list each status separately and tie both to `/v1/messages` requests that use `context_management`, where a `compact_20260112` edit enables compaction on supported models.